Are the people using a design studio's listed integration mostly chatting with Claude, or are they programmers working in a coding tool? The studio's documentation writer needs to know before deciding which audience her next guide should address.

Claude's connector dashboard answers this with its usage-by-product view. For a connector published in the Claude directory, the view shows tool calls, the individual uses of the connector's tools, in Claude, Claude Code, Cowork, and other Claude products. By comparing the counts, the writer can see whether Claude Code accounts for more activity than Claude or Cowork and plan the guide accordingly. Anthropic announced the dashboard as a public beta on June 8, 2026. It is on the Submissions page, and viewing it takes Admin or Owner access on a Team or Enterprise plan.